before-after-examples.md is a reference file in the brand-voice-enforcement skill of the Brand Voice plugin, a Tribe AI plugin for Claude Cowork. It sits in the partner-built folder of the GitHub repository anthropics/knowledge-work-plugins, at `partner-built/brand-voice/skills/brand-voice-enforcement/references/before-after-examples.md`. For each content type that it covers, the file gives three things: a generic version of the text, a version with brand voice enforced, and annotations that explain what changed between the two and why.